**Matching two digests to Claude Enterprise MCP tunnel images**

If a Claude Enterprise MCP tunnel deployment contains the following digests, its images come from release 3.0.0:

```
sha256:c2c8d7e0b49f5cd892d76e9912d87a7c543d929425637d7d2fa7a57d1444f94b
sha256:c146ff0fe686494319ef97252d598165e0ae04f75ab0be15b1639bb4db176593
```

The first line, beginning `c2c8`, is the tunnel client image, `tunnel-client` at `v0.4.9`. The second line, beginning `c146`, is the proxy image that also runs the setup component, `tunnel-gateway` at `v1.0.0`.